Getting `transcripts_storage_required` back closes off one workaround in Enterprise Frontier Safeguards (beta). After Anthropic refuses the bucket in `transcripts_storage`, a developer may resend the Admin API attach request, which sets a workspace to use customer-owned storage, without that field so that only `safeguards_storage` is attached. When that reduced request returns `transcripts_storage_required`, there are two ways forward. One is to use a bucket that can receive Transcripts and Safety Cases. The other is to contact your Anthropic account team.